**Will an activity poll ever stop on a busy org?**

*People are working in sessions while I paginate. Could `next_page` go on forever? And do later pages need only the token?*

With `order_by=updated_at`, the Claude Enterprise Compliance API remote session list follows new activity and finishes once it reaches the present, at which point `next_page` is `null`. Until then, pass each `next_page` value as `page` and repeat the same parameters on every request; the token doesn't replace them.

Two results are normal. Sessions last active shortly before your `updated_at.gte` or `updated_at.gt` time can be included. A session can also appear more than once, either because runs overlap or because it was active while a single run was paging.